`cache_control` can move to the newest, final block on every request of an append-only Claude conversation. Earlier content in such a conversation never changes, so the lookback (the backward search for entries written by prior requests) in the next Messages API call finds the write from the turn before. One condition limits this approach to prompt caching: each turn must add fewer than 20 blocks, or the prior write falls outside the search.